**Go developer here. Which fields on a vault's environment variable credential should I tighten, and what are they called in my SDK?**

Two fields matter for an environment variable credential in a Claude Managed Agents (beta) vault. In Go, and also in C#, they are `InjectionLocation` and `Networking`.

- **Injection location:** the recommended choice is request headers only. The base name is `injection_location`, and Java and PHP spell it `injectionLocation`.
- **Networking:** use `limited`, and list only the hosts the key is meant for. Outside C# and Go the field is `networking`.

A key for an order-tracking service, for example, would be injected only into headers and limited to that service's host. Environment variable credentials are not available with self-hosted sandboxes.